**Q: Our dashboard lumps `"auto_mode_block"` and `"auto_mode_no_verdict"` together as "the classifier said no." Is that fair? These come from Claude Code's safety events.**

Only one of them is the classifier saying no. In Claude Code's OpenTelemetry `claude_code.safety_event`, the category `"auto_mode_block"` means the auto mode classifier blocked the tool call. Its detail attribute is `classifier_category`, which needs `OTEL_LOG_TOOL_DETAILS=1` and names the built-in rule behind the block, such as `"data_exfiltration"`.

`"auto_mode_no_verdict"` means there was no usable classifier verdict, such as after a failed request. Look at `reason_code` for that one. Splitting the two separates real blocks from missing verdicts.

Both values describe events from v2.1.307 through v2.1.311. Claude Code v2.1.312 and later don't send the safety event; use `tool_decision` for refused calls.